Whatever goes wrong with the link between Claude and a car-wash chain's chemical-stock server, the developer's habit is to redeploy and hope. The connection check for a Claude Enterprise MCP tunnel, which searches the `tunnel-client` log for `relay authenticated` and `at capacity` and on Helm also lists pod readiness, points to a specific fix for each bad result:

- **No `relay authenticated` line, even after searching again:** follow "The tunnel client never connects".
- **A pod that stays below `2/2` under `READY`:** follow "A rollout doesn't finish".
- **A route name absent from the `relay authenticated` lines:** add the route.
- **An `at capacity` line:** follow "The tunnel is at capacity".

The last case has one exception. An `at capacity` line needs no such follow-up when it's an older line from a Helm pod that shows `2/2`.